The Files API is the retrieval route for deliverables of an outcome (rubric-graded work) in Claude Managed Agents (beta). Three details make it work. The session should be idle before fetching. The request is scoped to the session with `scope_id=session.id`. And `files.list` needs the `managed-agents-2026-04-01` header in order to use `scope_id`. The files fetched are those the agent wrote to `/mnt/session/outputs/`, a directory that self-hosted sandboxes lack.